# Troubleshooting: a Workspace is missing from List Workspaces

**Symptom.** A call to `GET /v1/organizations/workspaces` on the Claude API succeeds, but a Workspace you expected is not in the results, even when you ask for it by ID with the `ids[]` query parameter.

**Cause 1: the Workspace is archived.** Archived Workspaces appear only when the boolean `include_archived` is true, and its default is false. Add `include_archived=true` to the request.

**Cause 2: it is the organization's default Workspace.** The boolean `include_default` also defaults to false, so the default Workspace is omitted until you send `include_default=true`.

**Cause 3: naming the ID did not override those flags.** The `ids[]` parameter narrows the results to the Workspaces you name, up to 100 of them, but `include_archived` and `include_default` still apply. Putting an archived Workspace's ID in `ids[]` does not bring it back unless `include_archived` is also true, and the same holds for the default Workspace and `include_default`.

**Cause 4: the caller can't list that Workspace.** IDs in `ids[]` that belong to Workspaces the caller can't list are left out of the response.

**Check.** Request the ID with both flags turned on:

```bash
curl -G https://api.anthropic.com/v1/organizations/workspaces \
    --data-urlencode 'ids[]=wrkspc_01AbCdEfGhJkLmNpQrStUvWx' \
    -d include_archived=true \
    -d include_default=true \
    -H 'anthropic-version: 2026-10-21' \
    -H "Authorization: Bearer $ANTHROPIC_API_KEY"
```

If the Workspace now appears in `data`, one of the two flags was hiding it. If it is still absent, confirm that the ID is correct and that the caller can list that Workspace.